**Finding Claude Tag endpoints in an SDK client**

To reach the beta Claude Tag API (Claude Enterprise only) from an SDK client, go through the beta part of the client, then the organization part. Java and Rust do this with method calls: Java uses `client.beta().organization().claudeTag()` and Rust uses `client.beta().organization().claude_tag()`. C# and Go capitalize each step, giving `client.Beta.Organization.ClaudeTag`. PHP chains with arrows, as `$client->beta->organization->claudeTag`, and TypeScript writes `client.beta.organization.claudeTag`. These are language-specific forms of one namespace, whose default spelling is:

```
client.beta.organization.claude_tag
```